**Point estimates at the cost-plausibility screen**

A bare point estimate is a single projected cost with no error band around it. At the cost-plausibility screen of a Claude model × effort cost search, such an estimate cannot establish that a model tier is too expensive to stay in the grid. Measured projection errors have run about 2× optimistic and 2.8× pessimistic, so the screen considers every projection within the documented error band.